# Choosing an `ant` CLI version for an `ant apply` project

`ant apply` syncs files in your repository with Claude API resources. The CLI version you need depends on what the project declares.

| Version | What it brings |
|---|---|
| 1.30.0 | Minimum for `ant apply` |
| 1.34.0 | Vault files |
| 1.40.0 | Paths under `multiagent.subagents.predefined_agents` or `multiagent.workflows.predefined_agents` |
| 2.18.0 | Avoids refusals of unedited deployments caused by `async_tools` |

**If you declare vaults.** While walking a directory, `ant apply` takes a file's kind from the first rule that matches: a top-level `type` field; the directory directly holding the file (`agents/`, `environments/`, `memory_stores/`, `deployments/`, `vaults/`); or a file name beginning with the kind, like `environment_staging.md`. That last rule excludes vaults, because other tools call their secrets files `vault.yml`. A file named `vault_staging.yaml` therefore needs to sit in `vaults/` or contain `type: vault`.

**If you declare deployments.** Some older versions read the `async_tools` field in the deployment response as an edit and refused deployments that nobody had touched. Updating to 2.18.0 or later avoids this.

**Refusals that remain on 2.18.0 and later.** A plan ends with `This plan cannot be applied:` plus a reason, and the command exits with `refusing to apply`, when a managed resource was edited, archived or deleted outside the files, for example in the Claude Console. A deployment that was paused or unpaused since its last apply is refused too, even when the server paused it after a failed run.

`--force` overwrites the outside edit or creates a replacement. It also overwrites any other changes people made, so check for those each time and use the flag for that one apply. A paused deployment stays paused after `--force`.